**Why tool output appears in a user turn of an Inference hooks request**

A developer writing an allow or deny server for Inference hooks (Claude Enterprise only) may look for a separate tool role and find none. Just two roles exist, `user` and `assistant`, and what a tool returned is filed under `user` to match the content model of the public Messages API. To tell message text, a tool call, a tool's output, and a file apart, switch on each block's `type`, which is `text`, `tool_use`, `tool_result`, or `attachment`. Those blocks live in the `content` array of each entry in `messages`.